How can a tool confirm that Anthropic received its answer to a Safety Case? It checks the result of the response request in the Safety Cases API, a beta part of the Compliance API. A 200 result carries the closed Safety Case, and the confirmation is the value `responded` in the field `status.reason.type`.